A price-comparison site's developer, Tunde, wants to show shoppers where a quoted figure came from and how fresh it is. So far he has kept his own side log of addresses and clock times. In the beta Claude Messages API, the record of a successful fetch already has places for both. A `web_fetch_tool_result` block reports the outcome of a web fetch tool call, and its success content is an object of type `web_fetch_result` with three fields. `content` holds the fetched material as a document block (`BetaRequestDocumentBlock`). `url` is a string with the fetched content URL. `retrieved_at` is an ISO 8601 timestamp of when the content was retrieved.

Tunde can display `url` as the origin, but `retrieved_at` is optional and may be null, so his page needs a fallback for results that arrive without a time.